**Decision guide: tool runner or your own loop for a browser driver**

Once a driver for Claude's browser use tool exists, two routes lead to a running agent in Anthropic's Python and TypeScript SDKs, where the browser toolset class is in beta. A driver is your subclass of `BetaAbstractBrowserToolset20260801`. Below it is called `MyBrowser`, and `backend` is your own wrapper around a browser automation library.

**Choose the tool runner when** you want the SDK to run the agentic loop. This route also offers early start, which lets a toolset call begin while Claude's response is still arriving. The run below enables it with two settings, streaming and the eager flag:

```python
client = Anthropic()
with MyBrowser(backend, url_policy=url_policy) as browser:
    runner = client.beta.messages.tool_runner(
        model="claude-opus-5-6",
        max_tokens=1024,
        tools=[browser],
        messages=[{"role": "user", "content": "Open iana.org and describe the page."}],
        stream=True,
        run_tools_eagerly=True,
    )
    for stream in runner:
        print(stream.get_final_message())
```

Each item that the runner yields is a stream, and `get_final_message()` reads its message. TypeScript spells the settings `stream: true, runToolsEagerly: true`, iterates with `for await`, reads `await stream.finalMessage()`, and calls `await browser.close()` in a `finally` block.

**Choose a manual loop when** you want to call `client.beta.messages.create` yourself. You then answer every member call with `browser.tool_result(call)` (TypeScript: `await browser.toolResult(call)`). The browser use tool requires you to stop at the first failed call in a turn and answer the later calls without running them.

**What goes in `tools`** depends on both the language and the route:

| Route | Python | TypeScript |
|---|---|---|
| Tool runner | `tools=[browser]` | `tools: [browser]` |
| Manual loop | `tools=[browser]` | `tools: [browser.toJSON()]` |

Only the TypeScript manual loop needs the `toJSON()` conversion.